**Screenshots, file sharing and the shortcut for Quick Entry**

In Claude Desktop on 3P (third-party), allowing screenshots of the screen and other apps is a Quick Entry setting with the key `quickEntryScreenshotsEnabled`. Allowing users to share files that are open in other apps has the key `quickEntryFileSharingEnabled`. The default shortcut for Quick Entry is set through `quickEntryDefaultShortcut`. All three appear in the Capabilities category of the managed configuration and have the badge for Admin Console support.